**Prefill support: what ended and what remains**

Prefill support, the ability to give Claude a partial assistant message to continue, was narrowed in two dimensions only. By model, the change covers Claude 4.6 and later models and Claude Mythos Preview; older Claude models keep accepting prefills. By position, it covers just the last assistant turn, so assistant messages added at other points in the conversation work as before. Most prefill use cases no longer require the technique, because model intelligence and instruction following have advanced.